**Q: Claude sent back three tool calls at once. One reply message per call, or how?**

Use one user message for all of them. On the Claude API, each call Claude makes arrives as a `tool_use` block in the assistant turn. Your client should answer every `tool_use` block in that turn with a matching `tool_result` block, put all of those results in a single user message, and then continue the conversation. A result is matched to its call by setting `tool_use_id` to the `id` of the `tool_use` block.

For your three calls, that means one user message holding three `tool_result` blocks. The rule is the same when the turn contains only one `tool_use` block, so you don't need separate code paths: collect however many calls there are and answer them all together.